Verdicts on latency levers should not depend on which lever happened to be tested first. For that reason, a measured latency search on a Claude API workload compares each remaining lever with the current setup, called the baseline, and leaves earlier kept changes out of the comparison. This applies to all planned levers apart from caching and the model, effort and thinking sweep. They are taken in the workload profile's order, measured one time each by the cheapest route that can detect them, in the stage known as measuring every other change once.